**Q: Someone in our chat pasted `/claude-api managed-agents-onboard` with no explanation. Where do I run that, and what does it replace?**

It is a command for Claude Code. Running it there lets Claude Code set up an agent for you in Claude Managed Agents, Anthropic's beta feature for autonomous agents:

```text
/claude-api managed-agents-onboard
```

The alternative is the manual path, which has four stages in this order:

1. Create an agent, which is the model, system prompt, tools, MCP servers and skills.
2. Set up an environment, the configuration for where sessions run.
3. Start a session, a running instance of the agent within that environment.
4. Stream the agent's responses.